Tomasz maintains a shared development machine and keeps deleting leftover search indexes by hand whenever a teammate's benchmark script crashes halfway. The Claude Cookbook guide "Enhancing RAG with contextual retrieval" (September 13, 2024) shows a cleanup pattern in Python that suits this problem.

Its hybrid search evaluation, `evaluate_db_advanced`, builds an Elasticsearch index named `contextual_bm25_index` for BM25 keyword search. The scoring work sits inside a `try` block, and the index is removed in the matching `finally` block, which Python runs whether the scoring finishes or raises an error:

```python
finally:
    if es_bm25.es_client.indices.exists(index=es_bm25.index_name):
        es_bm25.es_client.indices.delete(index=es_bm25.index_name)
```

Here `es_bm25` is the guide's `ElasticsearchBM25` wrapper object, `es_client` is its Elasticsearch client, and `index_name` holds the index name. The existence check comes first, so deletion is attempted only when the index is present. The guide's run ended by printing `Deleted Elasticsearch index: contextual_bm25_index`.